Lena's team keeps an old configuration folder that is due for removal. She wants whoever is using Claude Code to see a heads-up when Claude edits it, without halting the work. A colleague also runs the same setup from a program that consumes streamed output.

A Claude Code hook, a script that runs automatically at an event, can return `systemMessage` in its JSON output. The field is a warning message shown to the user. The script exits 0 and prints:

```json
{ "systemMessage": "config/legacy is scheduled for removal" }
```

In Agent SDK output and in `--output-format stream-json` output, the message can arrive as an `SDKInformationalMessage`, so the colleague's program should look for that type. The string is capped at 10,000 characters. Every event accepts the field, but some discard it, such as `Notification` and `StopFailure`, and some deliver it somewhere other than the transcript.